**`accumulate_managed_agents_event`: snapshot first, event second**

`accumulate_managed_agents_event` folds the preview events of Claude Managed Agents (beta), `event_start` and `event_delta`, into an `agent.message` snapshot, an object holding the text received so far. In the Python SDK the prior snapshot is the first argument and the stream event is the second. The helper does not key snapshots by event ID, so the caller stores them in a dictionary.

```python
previews: dict[str, BetaManagedAgentsAgentMessageEvent] = {}

# on an event_delta
preview = accumulate_managed_agents_event(previews.get(event.event_id), event)
```